**Interpreting a null seat quantity in the Compliance API feed**

When a seat type maps to null instead of a number, that item is unlimited or unmetered, so it should not be read as zero seats. Such seat-type-to-quantity maps show an organization's subscription seat quotas before a change (`previous_value`) and after it (`current_value`). They come from `GET /v1/compliance/activities`, in a `claude_organization_settings_updated` activity whose `updates` array includes an entry of type `subscription_item_quotas`.